Deviation log entries in the Claude Code Migration Kit's `RULEBOOK.md` template record departures from the documented migration process. They are written at gates, either by the human or with the human's sign-off. The template states the principle as "A deviation nobody logged is a deviation nobody approved," and it points to Run 1's skipped review pass as the model entry.